Cost Basis Stack Per Wallet (`COST_BASIS_STACK_PER_ACCOUNT`) is a TRES Finance report whose raw_data tab is analyzed lot by lot. The tres-report-analyzer playbook in the TRES Finance plugin for Claude Code instructs Claude to give the total lot count, total cost basis and total unrealized gains. Claude then lists the top 5 lots by unrealized loss, which the playbook calls tax-loss harvesting candidates, the top 5 by unrealized gain, and the oldest lots by Purchase Date. The checklist ends with any impaired lots and their total impairment amount, plus a breakdown by Cost Basis Method (FIFO, LIFO, etc.).